**How Anthropic learns about a request before it's forwarded**

Before a Claude Code session's request moves on from a self-hosted Agent Proxy (the proxy you run in your own network) to its destination, Anthropic receives a description of that request. For the session's connections to the Anthropic API, one such description can cover all of them. These descriptions are called checks.